**`PreToolUseHookSpecificOutput` (Claude Agent SDK, Python)**

`PreToolUseHookSpecificOutput` is the shape a hook callback returns under `hookSpecificOutput` for the `PreToolUse` event, whose input names a tool about to be executed. It requires `hookEventName` set to `"PreToolUse"` and allows four optional fields. `permissionDecision` takes `"allow"`, `"deny"`, `"ask"` or `"defer"`. `permissionDecisionReason` and `additionalContext` are strings, and `updatedInput` is a dictionary.

```python
class PreToolUseHookSpecificOutput(TypedDict):
    hookEventName: Literal["PreToolUse"]
    permissionDecision: NotRequired[Literal["allow", "deny", "ask", "defer"]]
    permissionDecisionReason: NotRequired[str]
    updatedInput: NotRequired[dict[str, Any]]
    additionalContext: NotRequired[str]
```